**Q: Our eval is expensive to run. How does a measured Claude API latency search keep the number of experiments manageable when there are so many levers?**

It works in stages, one workload at a time. Crossing every lever (a change that might cut latency) with every other is unaffordable on any real eval, so the search never attempts it. The measuring goes in this order:

1. Caching is measured first.
2. Model, effort and thinking are swept together, and each model x effort x thinking setting is called a configuration.
3. Every other change is measured once.
4. Combinations, meaning sets of changes switched on together, are tried on the best configurations.

Because combinations go only onto the strongest configurations, the weaker ones from the sweep don't multiply the work.